**Whose country goes in a user profile's `country` field?**

*Our company is based in the US, so I was going to put "us" on every Claude API user profile we create. Correct?*

Two things need to change. When you call the beta Create User Profile endpoint (`POST /v1/user_profiles`), `country` in `external_user_details` is the country of the entity the profile represents, as your platform determines it, and not the country of your platform. The value must also be an ISO 3166-1 alpha-2 code in upper case, so write `US` and not `us`.

Only the form is checked: two uppercase ASCII letters, matching `^[A-Z]{2}$`. Picking the right code is up to you. The field is optional, and the legacy `user-profiles-2026-03-24` and `user-profiles-2026-08-18` beta headers do not accept `external_user_details`.